When the destination of a Claude API file download is an `OutputStream` of any kind, the Anthropic Java SDK's binary response can feed it directly. Take the body of the `HttpResponse` and call `transferTo` on it, passing the stream. A file stream on `path` serves as the destination below, and `params` represents the download parameters.

```java
import com.anthropic.core.http.HttpResponse;
import java.nio.file.Files;
import java.nio.file.Paths;

try (HttpResponse response = client.files().download(params)) {
    response.body().transferTo(Files.newOutputStream(Paths.get(path)));
}
```